`bedrock-2023-05-31` is the value a Rust client puts in its `anthropic-version` header to call Claude models numbered 4.6 or lower on Amazon Bedrock's `bedrock-runtime` endpoint. The header must be set because the Anthropic Rust SDK has no version from before API version `2026-10-21`, which those models do not support on Bedrock. The SDK and its companion crate are installed with two commands:

```bash
cargo add anthropic --features bedrock
cargo add tokio --features macros,rt-multi-thread
```